**Which Claude telemetry contains prompts**

Prompt text reaches an observability stack from Cowork without anyone switching it on, while from Claude Code it arrives only if the engineering team enables the documented opt-in for prompt logging. Left alone, Claude Code sends operational data. Where policy calls for keeping Cowork prompts out of telemetry, the place to filter them is the organization's collector. Both behaviors are defaults of each product's OpenTelemetry export.